While proofreading a landing page, a copy editor finds a bold claim with no support behind it and a product detail that might be out of date. He wonders whether one automated first pass could catch both kinds of problem.

At Anthropic, Claude Tag handles both in the marketing legal review Slack channel. Claude Tag is Claude working inside chat tools like Slack. In that channel it can spot issues for legal, such as unsubstantiated marketing claims, and it can also help check factual statements in the marketing content.

The fact-checking depends on access. In that channel Claude Tag has access to the company Slack, an internal knowledge index and the public web, which give it material to check statements against. Anthropic's August 28, 2026 post "How Anthropic employees use Claude Tag" adds that results vary with the tools connected and how Claude Tag is set up.